# Five assumptions that stop holding at Claude API version `2026-10-21`

The Anthropic SDK releases for this API version send API keys as `Authorization: Bearer <key>` in place of `X-Api-Key`. These beliefs, often carried over from older code, need correcting.

**"`"X-Api-Key": null` tells the TypeScript client that my proxy adds the credential."** That worked on v0 of `@anthropic-ai/sdk`, alongside `Authorization: null`. On v1, a client with no credential of its own must put `Authorization: null` in `defaultHeaders`; the other spelling is not accepted.

**"Java's `apiKey` builder method fills `X-Api-Key`."** On `AnthropicOkHttpClient` it now produces a bearer token. For a proxy that reads the old header, leave `apiKey` out and write `AnthropicClient client = AnthropicOkHttpClient.builder().putHeader("X-Api-Key", apiKey).build();`.

**"An `http` to `https` hop on one host keeps my Ruby key."** The Ruby SDK counts that redirect as cross-origin and removes `Authorization` when it follows any cross-origin redirect. The key sits in that header now, so it is removed too.

**"Client-level `extraHeaders` in PHP reach every call."** A request's own `extraHeaders` replace the client's, and each `$client->beta` endpoint that needs a beta header has them. Restore `X-Api-Key` with a middleware registered as `new Client(apiKey: $apiKey, requestOptions: ['middleware' => [$sendXApiKey]])`, where `$sendXApiKey` calls `$next($request->withoutHeader('Authorization')->withHeader('X-Api-Key', $apiKey))`.

**"Every client changes its header."** Several used bearer tokens before the upgrade: `AnthropicBedrockMantle` (Python), `@anthropic-ai/bedrock-sdk` (TypeScript), `MantleAwsClientOptions` (C#), `bedrock.MantleClientConfig` (Go), `Anthropic\Bedrock\MantleClient` (PHP), `Anthropic::BedrockMantleClient` (Ruby), and Java's `AwsBackend`, `BedrockBackend` and `BedrockMantleBackend` builders.